**Q: I want to add an environment variable to the Anthropic Ruby SDK and I have a name that feels more Ruby-like. How much freedom do I have?**

Matching the other SDKs is the default. The anthropic-sdk-ruby CLAUDE.md applies that default to anything cross-SDK: environment variable and option names, header semantics, credential precedence, the non-streaming `max_tokens`/timeout guard, telemetry values and helper shapes. One example of a helper shape is the accumulated stream returning the non-streaming `Message`. Diverging isn't forbidden, but the document asks that a deliberate divergence be mentioned in the PR. For your variable, use the name that the other SDKs use, or say in the PR that you chose a different one on purpose.